A graduate student links his Mac's texting to his coding assistant. A message he sends himself from his phone arrives at once, but his lab partner's texts go nowhere.

Both results are the defaults of the iMessage channel plugin for Claude Code. Self-chat means starting a conversation with yourself in Messages on any device signed into your Apple ID. It bypasses the plugin's access gate with no setup, because the server learns your own addresses at boot and lets them through unconditionally. Everyone else falls under the default policy, `allowlist`, where nothing passes until the sender's handle is added. A handle is the phone number or email address that iMessage uses for a sender.

To let the lab partner in, the student runs `/imessage:access allow <address>` in Claude Code, in this form:

```
/imessage:access allow +15551234567
```